Anthropic Interviewer, the research survey tool on Claude Free, Pro and Max, processes personal data. Anthropic describes this processing separately for two periods. One description covers the personal data that the tool processes for interviews completed after March 23, 2026. The other covers the personal data that it may have processed for interviews completed in December 2025.